# Worked example: when does Claude Desktop restart onto a version IT installed?

A company with a third-party (3P) Claude Desktop deployment sets `disableAutoUpdates` to `true`, `installedUpdateEnforcementEnabled` to `true` and `installedUpdateEnforcementHours` to 6. Dana's Windows laptop has an install from the `.msix` package.

**09:00.** IT's tool installs a newer version while Claude Desktop is open. The app finds it and adds **Relaunch to update** to the sidebar; clicking would move Dana to the new version. (A Linux colleague sees the same prompt after `apt` installs the version.) Dana ignores it, and the six hours begin.

**12:00 to 13:00.** The laptop sleeps. Only time with the app open and the computer awake counts, so three hours have accrued at 13:00, and the limit moves to 16:00. Had the app started anew, the count would have returned to zero.

**16:00.** Six hours are complete. Since the key holds a number from 1 to 72, Dana's typing doesn't postpone anything. Claude is working on a task, however, so the restart waits for it. A task on an SSH host that the app expects to pick up again afterward wouldn't cause this wait.

**16:20.** The task finishes and the app closes to switch versions, but Windows refuses the switch. Claude Desktop comes back on its previous version with **Relaunch to update** showing. It won't retry by itself before its next start or before IT installs a newer version.

With `installedUpdateEnforcementHours` unset, the app would have counted 72 hours and then waited until the laptop had been idle for 10 minutes.